**My handler treats any server-side timeout from the Claude API as an error response. Does that still hold with Resumable Messages on?**

Only in limited cases. With Resumable Messages enabled (beta header `resumption-2026-10-08`), a request that reaches the server timeout, the time the API works on one request, ends in a 200 response containing:

```json
{
  "stop_reason": "server_timeout"
}
```

This stop sometimes arrives earlier than the timeout value. If the response has a resumption token, resume it exactly as you resume a `max_tokens` stop.

A `timeout_error` response is still possible, but only when the request has no new output or the API can't stop it cleanly. Keep your error branch and add a check for `server_timeout` on 200 responses.